Code deployed to Cloud Run, GKE, or Compute Engine picks up the workload's attached service account automatically when it uses the SDK client for Claude Models on Google Cloud (Anthropic managed). A developer working on a local machine runs `gcloud auth application-default login` instead. Both paths work because the client obtains its access token from Google's Application Default Credentials (ADC) and accepts every credential source that ADC supports.